**Omitting `matcher` on a Claude Code PostToolUse hook**

The `matcher` of a Claude Code `PostToolUse` hook normally filters by tool name. Omitting it, or setting it to `"*"`, makes the hook run after any tool completes successfully. The hook can then work out what changed on its own, for example with this command:

```bash
git status --porcelain
```

To cover tool calls that fail, add the same hook under the `PostToolUseFailure` event.